`ZoomMtg`, the CDN global for the Zoom Meeting SDK's full-page Client View, joins a meeting in a fixed sequence in the Zoom plugin's `build-zoom-meeting-sdk-app` skill (anthropics/knowledge-work-plugins). It calls `preLoadWasm()`, then `prepareWebSDK()`, then `init()`, and `join()` runs inside init's `success` callback.

```javascript
ZoomMtg.preLoadWasm();
ZoomMtg.prepareWebSDK();

ZoomMtg.init({
  leaveUrl: window.location.href,
  patchJsMedia: true,
  disableCORP: !window.crossOriginIsolated,
  success: function() {
    ZoomMtg.join({
      sdkKey: 'YOUR_SDK_KEY',
      signature: 'YOUR_SIGNATURE',  // Generate server-side!
      meetingNumber: 'MEETING_NUMBER',
      userName: 'User Name',
      passWord: '',  // Note: camelCase with capital W
      success: function(res) { console.log('Joined'); },
      error: function(err) { console.error(err); }
    });
  },
  error: function(err) { console.error(err); }
});
```